**Claude Code VS Code extension and the `claude` command**

The Claude Code VS Code extension carries its own private copy of the CLI, stored inside the extension directory and used for the extension's chat panel. It does not add that copy to PATH and does not place `claude` in the standalone install location. With only the extension installed, `~/.local/bin/claude` does not exist. Run the standalone Claude Code install if you want to use `claude` from a terminal.